**Decision guide: manual upload or repository sync for a Claude organization marketplace**

On Claude Team and Enterprise plans, a plugin marketplace that you create yourself gets its plugins from uploaded ZIP files or from a synced repository. The table compares the two.

| | Manual upload | Repository syncing |
|---|---|---|
| Input | Individual plugin ZIP files, through the admin UI | A private GitHub or GitLab repository |
| Best for | Quick iteration, one-off tools, teams with no plugins in Git | Multiple developers, version-controlled updates |

**Choose manual upload** when you have finished files in hand. You click "Add," select "Upload a plugin," pick a new marketplace (preselected the first time) or later an existing one, and click "Upload." A new marketplace needs a name. The constraint to check is the file: it must be a valid .zip under 200 MB. Updating needs no cleanup, because a plugin uploaded under the name of an existing one is saved as a new version. The old one doesn't have to be deleted first, and earlier versions are kept.

**Choose syncing** when plugins are managed as code. With GitHub, the repository can live on github.com or on your organization's GitHub Enterprise host, and after you push changes a sync is triggered manually or automatically. The constraint here is visibility: a github.com repository has to be private or internal, since organization marketplaces don't accept public repositories.

**Choose both** when needs differ across plugins. The approaches work in parallel, for example a GitHub-synced marketplace for core plugins and a separate manual marketplace for ad-hoc tools.